Work done in Claude Code or Cowork entirely on your own computer is meant to stay out of your usage summary. A cloud session is also meant to be omitted when Anthropic can tell Claude used a tool on your computer, browser or phone, as is any session involving a health integration or linked Personal Finance accounts. The feature with these exclusions is the monthly recap on Claude's Reflect page (Free, Pro, Max and Ultra plans, memory on). Excluding a session from the recap does not stop the recording of how long you had Claude open during it.